Millennium, which Anthropic described as one of the world's largest alternative investment management firms, was named on August 6, 2026, as Anthropic's partner in co-developing a digital risk analyst. Anthropic announced the work in an article titled "Millennium and Anthropic are building a digital risk analyst with Claude." As the title indicates, the analyst is built with Claude, Anthropic's AI model, and the two companies were developing it together.